**Why you don't have to paste repository guidance into Slack**

Guidance stored in a repository reaches Claude with no extra prompting, so there's no reason to repeat it in your message. On the turn after Claude Tag clones a GitHub repository into a session, three kinds of files are loaded automatically: the repository's `CLAUDE.md`, the file `.claude/CLAUDE.md`, and the Markdown files matching `.claude/rules/*.md`.